**Comparing the first three phases of Clinical Trial Forecast**

Clinical Trial Forecast, a Claude Science skill in Anthropic's life-sciences repository, works from files that the user supplies. Its first three phases come before the simulation is built, and they differ in task and in scale.

| Phase | Task | Count by run size |
|---|---|---|
| 1. Registry | Ranks related trials from the user's records | Not listed by size |
| 2. Trial cards | Writes a fact card for each key trial from a 24-item checklist, and a second agent checks the numbers | 3, 8, 15 or 25 cards |
| 3. Research | Answers questions from the user's files and re-derives the key numbers | 2, up to 8, up to 48 or up to 128 questions |

The counts correspond, in order, to the sizes `test`, `small`, `medium` and `full`, with `small` as the default. Size also sets the number of model rounds: 1 for `test`, up to 2 for `small`, and up to 3 for both `medium` and `full`. The README suggests `test` first as a setup check. Bigger sizes run longer, within an overall range of about an hour to most of a day.

The user's files also come in two kinds. Records are ClinicalTrials.gov entries in API v2 JSON. The record of the trial being forecast is required, and records of similar trials and of other drugs in the class accompany it. Documents are papers, protocols, analysis plans and regulatory reviews, supplied as text, Markdown or HTML. PDF and Word files are accepted, but the run is unable to search them.